When a scheduled task that Claude set up in Claude Cowork uses tools without asking first, as the changelog of October 1 described, the reason is its approval mode: tasks Claude creates begin in Auto if the organization permits that. Editing the task is how a person switches it to Manual. Anyone whose message box shows **Chat** and **Cowork** is on the legacy interface, where the same two modes are named **Manually approve** (Manual) and **Automatically approve** (Auto).